**Q: A colleague told me Claude Science shows you its plan and waits before it does anything, without you having to switch that on. Is that right? And is there anything underneath the approval prompts?**

Your colleague is right. Plan mode is on by default in Claude Science, so the agent drafts a step-by-step plan and waits for approval before executing it.

There is also a technical layer beneath the human-approval broker, the component that asks a person to approve actions such as code execution and host file access. That layer is an OS-level sandbox. It provides allowlist-proxy network egress, defenses against SSRF (server-side request forgery) and DNS rebinding, and seccomp hardening.